Users of a travel itinerary builder can rewrite an earlier message or switch to a different Claude model partway through planning. After either action, the developer sees the long system prompt still read from the prompt cache while much of the conversation is not.

A dropped thinking block can produce this pattern on the Claude API. Thinking blocks carry Claude's reasoning, and one can be dropped from the context after a model switch or an edit to the conversation history. The preserved thinking rules govern when that happens.

When a block is dropped, or removed through thinking block clearing, the cache for tools and the system prompt is kept. The message cache misses from that block on. The developer can therefore locate the earliest block that went away and expect misses in the messages from that point, so losing an early block affects more of the conversation than losing a late one.